# Finding Answers and Recording Them in Anthropic's Customer Support Plugin

Support work both consumes knowledge and produces it. Anthropic's Customer Support plugin has a slash command for each direction, along with skills that cover the related methods.

Finding an answer is the job of `/research`, which performs multi-source research on a customer question or topic and scores its confidence in the synthesized result. The README illustrates it with this prompt:

```
/research Does our platform support SSO with Okta?
```

In that illustration, the search spans docs, the knowledge base, previous conversations and web sources. The answer states a confidence level and attributes its sources. The `customer-research` skill covers the methodology of multi-source research, source prioritization and answer synthesis. A separate skill, `response-drafting`, concerns communication: best practices, tone guidelines and templates for common scenarios.

Recording an answer is the job of `/kb-article`, where KB stands for knowledge base. It drafts an article from an issue that has already been resolved, and its purpose is to reduce future ticket volume. The README's example concerns a repeat problem:

```
/kb-article How to configure webhook notifications —
just resolved this for the third customer this month
```

The illustrated output is a structured how-to article optimized for search. It has prerequisites, step-by-step instructions, verification steps and common issues. Standards for article structure fall under the `knowledge-management` skill, which also covers writing for searchability, review cadence and maintenance.